Marking a PDF page as DRAFT, REVIEWED, APPROVED or CONFIDENTIAL is done with a stamp, and those four labels are only examples, since any label is allowed. Putting a logo, initials or a signature on the page is done with an image annotation. Both types are available in `/pdf-viewer:annotate`, part of the PDF Viewer plugin in anthropics/knowledge-work-plugins, which points to its sibling command `/pdf-viewer:sign` for images.